**Q: No Anthropic account team here, but we do have Legacy ZDR. Any way to get Claude Opus 5.6 under it?**

Yes, through an application in the Verification Portal. An organization without an account team has to apply there to use Claude Opus 5.6 under legacy zero data retention (Legacy ZDR), unless it already qualifies for Enterprise Frontier Safeguards.

Approval isn't guaranteed, as some applicants are turned down. Submitting also isn't enough: if you need to apply, your existing arrangement covers Claude Opus 5.6 only once Anthropic has approved the application.

A Legacy ZDR organization can also use Claude Opus 5.6 by enabling 30-day retention on one workspace. That setting covers the workspace's requests to all models, while your other workspaces stay on Legacy ZDR.